**What goes in `quickstart-agent.md`?**

*I expected to write JSON to create my first agent on self-hosted Claude Managed Agents, but a colleague says that a Markdown file works with the `ant` CLI. What does it look like?*

Your colleague is right. The frontmatter, the block between the `---` lines, carries the name, the model and the tools, and plain text follows it. Save this as `quickstart-agent.md`:

```markdown
---
name: Quickstart agent
model: claude-opus-5-6
tools:
  - type: agent_toolset_20260401
---

You are a helpful assistant.
```

With `ant` pointed at your server, create the agent:

```bash
ant apply --yes quickstart-agent.md
```

This file gives the agent the built-in tools and lets it run them without asking you first. On the development Compose stack, those tools run in containers on your Docker host, so use a machine that holds nothing you need to protect.